**Turning the camera on, off or over in the Zoom Video SDK for Web**

An app that lets a user pick a camera needs the available devices, the one in use, and a way to change it. On the `Stream` media object of the Zoom Video SDK for Web, the devices arrive as `MediaDevice[]` from `getCameraList()`, the current ID arrives as a string from `getActiveCamera()`, and the change is made by `switchCamera(cameraId)`. Turning the camera on takes an optional options argument through `startVideo(options?)`, while turning it off takes no arguments through `stopVideo()`. Both of those calls return `ExecutedResult`.

```typescript
const stream = client.getMediaStream(); // after join
stream.switchCamera(cameraId);
stream.startVideo();
```